If one agent saves notes to a file during a workflow run, the other agents in that run are working with the same file, yet their conversation histories stay apart. Claude Managed Agents (beta) arranges it this way: a workflow run, which executes a program that coordinates many agents, places all of them in the session's sandbox, along with any mounted memory store's files. The separate histories come from session threads, one per agent, which the server creates on the workflow's demand.